**Q: With `blockReadsOutsideWorkingDirectories` set, I expected a prompt whenever a shell command might read outside the session's folders. In Auto mode I get none. Why?**

Claude Desktop v19.39161.1 (December 17, 2026) removed that prompt in one case: third-party deployments where Claude uses Anthropic's API directly. There, in Auto mode, a shell command that may read outside the session's folders no longer asks the person, and Auto mode's safety check makes the decision instead.

The setting still has an effect on Claude's file tools, which continue to refuse reads outside the session's folders. The change concerned shell commands in Auto mode only, so distinguish between those two routes when you review what Claude can read.